Restricting billing to customers' own access tokens has a side effect on older apps in Claude Platform's Linked billing beta. Anyone who approved nothing but the deprecated `org:billing_attribution` scope holds no such token, and the `access_token` from their code exchange isn't one either. The app has been billing them as its operator service account, so billing for them stops under the restriction. The change that causes this is turning off operator-only authentication.